The IT manager at a mid-sized architecture practice is drafting a timeline and assumes staff will spend weeks trying an AI tool on practice exercises before it touches actual project files. She asks whether that waiting period is really needed.

According to Anthropic's guide "Deploying Claude across your organization", it is not a technical requirement for Claude Cowork: "Connecting the systems to get real work done is possible on day one." The guide also places this connection first in the adoption arc it describes, which runs from connecting Claude to real work, to getting one deliverable back, to encoding what worked as a skill, to bundling and sharing it.

Her timeline can therefore open with connecting the practice's systems on the first day and aim for a single real deliverable soon after, because the later stages build on that result.